**A long Claude API conversation whose summary never arrived**

An agent expects to swap its lengthy history for a summary, but the Claude API returns none. Safeguards cover the summary-writing call of compaction, and they can decline it. No fallback model steps in to write the summary, so the agent should hold on to every original message. The response signals the case with `stop_reason: "refusal"`. Under threshold compaction there is a second sign, a `compaction` block with `content` set to `null`.